# Should a Claude Enterprise organization leave the legacy analytics reports?

The Claude Enterprise Analytics API has four report endpoints under `/v1/organizations/analytics/`: `usage_report`, `cost_report`, `user_usage_report` and `user_cost_report`. All four are legacy, and all four remain supported. Their successor is the Usage and Cost Analytics API, a beta with two endpoints, `/analytics/usage` for token and request counts and `/analytics/cost` for cost in USD.

Migrating pays off when one of these needs applies:

- **Complete breakdowns.** Each time bucket from `usage_report` or `cost_report` holds its top 100 groups at most. The newer endpoints return a row for every combination that has data.
- **Identity combined with other dimensions.** Both usage and cost can be grouped by `actor` (the identity behind a request) or `actor_type` alongside further dimensions.
- **Control over ordering.** Rows can be ranked across the whole range by a metric you select, or sorted by time bucket.
- **Shared code.** The same integration works for Claude Console organizations.
- **Project reporting.** Organizations with access to project tags can see usage and cost by claude.ai project and project tag.

The price of switching is modest on the request side. One header is added, `anthropic-beta: analytics-usage-cost-2026-08-24`, and the existing key keeps working. So do the earliest date, the 456-day lookback, the 31-day span, the cursor rules and the organization-level rate limit. Metric and amount fields, user `actor` fields and `data_refreshed_at` keep their form. Filter and dimension names and values survive too, apart from `user_ids[]` and the Claude Tag product value.

Response parsing needs more work. The legacy bucketed reports list time buckets oldest first, empty ones included, and `limit` counts buckets. The newer API lists rows ranked by `order_by`, and `limit` counts rows. Every row carries its own `starting_at` and `ending_at`, its dimensions in `group`, and its metrics in `usage` or `cost`.